`claude plugin list` is the shell command that prints the plugins installed in Claude Code, giving each one's version, its scope, and a status such as `Status: ✔ enabled`. It shows the same list as the **Installed** view of the interactive panel that `/plugin` opens inside a running session. Either one is the first check for a plugin that installed successfully but whose skills, hooks, or servers aren't doing anything.

```shell
claude plugin list
```